Some members of a Claude Enterprise organization try Claude a single time and never come back. When that pattern is common, the place to investigate is onboarding and the expectations it set, for example what members were promised in their first session. Admins spot the pattern through a breadth signal (one that tracks whether usage is taking hold) called members returning week over week.